A community manager for a public repository notices that some contributors leave confident but mistaken comments on an agent's output. She fears the agent will absorb those mistakes as lessons.

The Warp team, whose self-improving agents on the Claude Platform turn human feedback into edits of skill files, advises assuming that feedback will sometimes be wrong. The agent should not accept it blindly. Warp names three safeguards. First, give the agent enough context to sanity-check what it is told. Second, filter whose input counts. Third, keep a human in the loop at either the filtering stage or the final-review stage. In Warp's issue triage loop, that final review is the step where a person reviews, approves and merges the improver agent's proposed skill edit before the next run picks it up.